Technicians at an elevator manufacturer submit a stack of service manuals for consistency checks, then message the operations engineer to ask whether the job is done. He answers by running a command on the self-hosted Claude Managed Agents server. The web app's developer wants the app to show progress itself.

The job is a dynamic workflow, a beta feature: an agent writes a script that starts many agents and combines their results, and the server executes the script in the background as a workflow run. A client application can track that run by following the run's states and events, so the web app can report on the job without a person in between.

The engineer's server-side `sched` command with `runs` lists the open runs. It supplies the session ID and run ID needed to end a run, and an ended run can't be resumed.